**Questions and Answers About Bio Research in the Claude Marketplace**

**What is Bio Research?**
It is a plugin for Claude, listed in the Claude marketplace. Its listing summarizes it this way: "Connect to preclinical research tools and databases (literature search, genomics analysis, target prioritization) to accelerate early-stage life sciences R&D".

**Who is it meant for, and at what stage of research?**
The intended users are life science researchers. The tools and databases it connects to are preclinical ones, and its stated focus is the early stage of research and development.

**How much does the plugin contain?**
Bio Research brings together 10 MCP server integrations and 6 analysis skills. An MCP (Model Context Protocol) server is a connection between Claude and an external tool or data source.

**Are the integrations and the skills separate offerings?**
No. The plugin consolidates all 10 integrations and all 6 skills into a single package.

**Which research areas does the summary single out?**
Three are named: literature search, genomics analysis and target prioritization.

**How can a user see which tools are available?**
The plugin provides commands, including this one:

```
/start
```

Running `/start` in Bio Research shows the available tools and helps the user get oriented.